**Q: I pasted a marketplace name into `marketplace.json` and Claude Code gave me two errors about it. One mentions "bidirectional-formatting characters." What's going on?**

The name contains a control character or a bidirectional-formatting character. For a plugin marketplace name like that, Claude Code reports `Marketplace name cannot contain control or bidirectional-formatting characters` in addition to `Marketplace name impersonates an official Anthropic/Claude marketplace`, which is why one problem produces two messages. A marketplace already registered under an impersonating name stops loading along with its plugins. Retype the `name` value using only ASCII letters, digits, `.`, `_`, and `-`, beginning with a letter or digit and with no `..` in it.